**I've never touched the Zoom Video SDK for Linux. What should I learn first, and what comes after?**

Newcomers get a five-step order from the video-sdk/linux skill of the Zoom plugin, which lives in Anthropic's knowledge-work-plugins repository. Begin by reading the SDK architecture pattern, Singleton → Delegate → Subscribe: get a singleton, implement event callbacks, then subscribe. Next, absorb the Linux specifics, namely that there is no Canvas API for SDK-rendered video and only raw data is available. Third, implement the session join, including its JWT authentication. Fourth, set up the environment by configuring PulseAudio, which audio requires, and the Qt5 libraries bundled with the SDK. Implementing features comes last.